**Async tools and mistimed user messages**

Async tools on the Claude API come with a timing caveat on the models that support them. Anthropic recommends a text that prompts Claude to reply to the user, and that text is added to the answer to a `wait` call. If the user's message goes in while Claude is calling other tools, no such answer exists to carry it, and Claude's reply often doesn't reach the application. Keep a message that can wait until Claude calls only `wait` or ends its turn.